By default, an agent in the Claude Managed Agents beta has no inference geography of its own. Each of its model requests follows the workspace's default inference geo, read at the time that request is served. To fix the geography on the agent, pass `model` as an object and add a pin of `"us"` or `"global"` alongside the model `id`. The field holding that pin is `inference_geo`, as in `{"id": "claude-opus-5-6", "inference_geo": "global"}`.